**Q: When a Claude API response cites the same passage twice, my reference list gets two entries for it. How should I deduplicate?**

Build a key from the document title and the cited text, and give each key one number. The `visualize_citations` helper in the Claude Cookbook's Citations notebook uses `f"{doc_title}:{cited_text}"` in Python:

```python
citations_dict = {}
citation_counter = 1

# for each citation in a text block:
doc_title = citation.document_title
cited_text = " ".join(citation.cited_text.split())
citation_key = f"{doc_title}:{cited_text}"
if citation_key not in citations_dict:
    citations_dict[citation_key] = citation_counter
    citation_counter += 1
text += f" [{citations_dict[citation_key]}]"
```

A repeat of the same passage from the same document then reuses its existing reference number. Since the title is part of the key, identical wording from a differently titled document gets its own number. Create the dictionary once, before looping over the response's blocks.